**Q: Worried about a race in the Claude Cookbook latency team code: the lead sends a helper new directions just as the helper is wrapping up. Is that redirect dropped?**

A redirect that reached the helper while it was still working is not dropped. In the Python recipe "Multi-agent teams under latency pressure and budgets", a helper's final text is posted to the lead's inbox when the helper finishes. Before that posting happens, the helper reads any message that arrived while it worked, so the lead's new directions get seen. The case is different for a helper that has already finished: messages are delivered only to agents whose status is "active" or "waiting", because a finished agent reads nothing.